# Troubleshooting the QuickDesign UGC video pipeline

The cases below follow the UGC video pipeline of the QuickDesign skill in anthropics/claude-plugins-community, which joins several Seedance 2.0 R2V (reference-to-video) segments into one talking-avatar video.

**The glasses are still on although the prompt says they are off.** The skill found empirically that the reference image wins over action-description wording. A segment whose state differs significantly from the source image, such as glasses off or an empty mouth, must have a state-matched reference made with nano-banana-2, under every transition style. Without one, expect visible state breaks at the cuts. Pure talking-head segments with no change reuse the source, and an ambiguous case calls for a one-line question in the plan summary before any credit is spent.

**The user wants a zoom-in/out feel.** Prompts must not contain camera-motion verbs like "slowly zooms in", "pulls back" or "static hold", since, by the skill's account, Seedance 2.0 R2V supplies breathing, head turns and gestures by itself. The opt-in framing-progression style gives the effect without image edits: every segment keeps the same source image, and the middle one adds the line "Medium close-up framing".

**A rendered video needs a new caption.** `fal-auto-subtitle` handles this as a post-processing step.

**The output is too low-resolution.** Run `topaz-video-upscale` or `bytedance-video-upscale` after the final concat.

**The default model may have been retired.** The pre-flight check for non-trivial requests shows what is listed:

```bash
quickdesign video models | jq '.data[] | select(.slug | contains("r2v") or contains("v2v"))'
```

If `seedance-2.0-r2v` is gone, the closest replacement takes its place. The pipeline itself stays valid, and only the model card's syntax details change, or a new card is added.